A backend developer at a legal-research startup wants to see how much of the product's Claude input comes from the cache, and how many web searches were made. Until now he has added up numbers from application logs.

Each row from Get Token Usage By Dimension, the Claude API's beta endpoint `GET /v1/organizations/analytics/usage`, has a `usage` object with these figures:

```json
"usage": {
  "cache_creation": {
    "ephemeral_1h_input_tokens": 0,
    "ephemeral_5m_input_tokens": 0
  },
  "cache_read_input_tokens": 3200000,
  "output_tokens": 891000,
  "requests": 128,
  "server_tool_use": {
    "web_search_requests": 10
  },
  "total_tokens": 5375500,
  "uncached_input_tokens": 1284500
}
```

Input is split three ways: `uncached_input_tokens`, `cache_read_input_tokens` and `cache_creation`, which holds the two `ephemeral` counts. Searches are under `server_tool_use.web_search_requests`. The `requests` field can be null, and for sandbox or code-execution events it counts execution spans rather than HTTP requests.